The TRES `transaction` query accepts server-side filters that the `tres-invoice-bill-matching` skill (TRES Finance plugin for Claude Code) uses when searching for the payment of an invoice or bill, so that the entire ledger isn't pulled. They are `platform` (such as `"ethereum"`), `timestamp_Gte` and `timestamp_Lte` for the date window, `children_Asset_Identifier_In` for the asset (such as the bill's `configuredAsset.identifier`), and `children_FiatValue_Between` for the fiat window. `children_BalanceFactor` is optional: `-1` for bills (outflow), `1` for invoices (inflow). If the results are still numerous, Claude asks for a tighter date or amount before presenting them.